Nobody at the moving company knows who wrote the cost-estimator bundle for Claude that arrived with a reseller's starter kit, yet the booking app can't launch without it. The developer has skimmed the main instruction file and considers the review done.

The bundle is an Agent Skill from an unknown source. When one has to be used, it calls for extreme caution and a thorough audit before use. Depending on the access Claude has when running it, a malicious Skill could lead to data exfiltration, unauthorized system access, or other security risks.

Reading `SKILL.md` alone is not enough. The audit covers every bundled file, including scripts, images, and other resources, and looks for:

* unexpected network calls
* unusual file access patterns
* operations that don't match the Skill's stated purpose

A cost estimator whose script opens unrelated directories would match the last two.